# Lecture notes: reading a Claude response that contains thinking (Go)

A reply from the Claude API is a list of content blocks. With thinking in play, the list holds two kinds that matter here, in a fixed order: any `anthropic.ThinkingBlock` items, carrying the reasoning, come first, and the final `anthropic.TextBlock`, carrying the answer, follows them. The Anthropic Go SDK separates them with a type switch on `block.AsAny()`.

```go
adaptive := anthropic.ThinkingConfigAdaptiveParam{Display: anthropic.ThinkingConfigAdaptiveDisplaySummarized}
resp, err := client.Messages.New(context.Background(), anthropic.MessageNewParams{
    Model:     "claude-fable-5-2",
    MaxTokens: 16000,
    Thinking:  anthropic.ThinkingConfigParamUnion{OfAdaptive: &adaptive},
    Messages: []anthropic.MessageParam{
        anthropic.NewUserMessage(anthropic.NewTextBlock("Which is larger, 7/9 or 11/14?")),
    },
})
if err != nil {
    log.Fatal(err)
}
for _, block := range resp.Content {
    switch b := block.AsAny().(type) {
    case anthropic.ThinkingBlock:
        fmt.Println("[thinking]", b.Thinking)
    case anthropic.TextBlock:
        fmt.Println(b.Text)
    }
}
```

**First observation: the fields differ.** Reasoning is read from `b.Thinking`, and the answer is read from `b.Text`.

**Second observation: the loop prints only what was requested.** Claude Fable 5.2 belongs to the group of models on which showing the reasoning is opt-in: Fable 5/5.1/5.2, Mythos 5/5.1/5.2, Opus 4.7+ and Sonnet 5+. Their default display is omitted, so `b.Thinking` is empty unless the request carries `Display: anthropic.ThinkingConfigAdaptiveDisplaySummarized`, as the first line above does.

**Third observation: the amount of reasoning is the model's call.** The request selects adaptive thinking, which Anthropic recommends for Claude 4.6+ models. In this mode Claude Fable 5.2 determines dynamically when thinking is warranted and how much of it to do. The caller's influence comes through the `effort` parameter, which is combined with adaptive thinking to balance cost and quality.